A freight-tracking startup found one of its Claude API keys pasted in a public forum, and the team wants keys to stop working outside company networks. IP allowlisting, a beta feature, fits: it denies covered requests whose public IP address falls outside a list of trusted ranges that applies to the whole organization.

Where to enable it depends on the organization type. A Claude Platform organization, like this startup, opens the Security page in the Claude Console (platform.claude.com/settings/security) and turns on the **IP allowlist** toggle. A Claude Enterprise organization finds the same toggle in claude.ai, on the **Organization and access** page under **Organization settings**.

Flipping the toggle has no effect by itself. Nothing changes until the startup saves, so the admin can turn it on, enter the ranges and save afterward.